The default workspace is a workspace that every Claude Platform organization has. Workspaces organize API usage within an organization, for example by project, environment or team. Three operations are unavailable for the default one: it cannot be renamed, it cannot be archived, and it cannot be deleted. It still has an ID with the `wrkspc_` prefix like any other workspace, and the Update Workspace endpoint accepts that ID but rejects a new name for it.